The same Claude model can carry one status on the Claude API and another on certain cloud services. Claude Sonnet 4.5, for instance, was retired on Anthropic-operated platforms on November 30, 2026, yet is available as a deprecated model on Amazon Bedrock (`bedrock-runtime`). Such differences occur where the platform decides its own retirement timing. That is the case for Amazon Bedrock, with its `bedrock-mantle` and `bedrock-runtime` model tables, and for Claude Models on Google Cloud (Google managed), which are known as partner-operated platforms.